**Worked example: a stamp and initials with the view-pdf skill**

Suppose a user of the pdf-viewer plugin, from Anthropic's anthropics/knowledge-work-plugins repository, wants a US Letter document marked as a draft and initialed. The plugin's view-pdf skill requires every annotation to carry an `id` (a unique string), a `type` and a 1-indexed `page`. Positions are in PDF points of 1/72 inch, measured from a top-left origin with Y increasing downward, and US Letter is 612×792pt.

A stamp one inch from the left and top edges of the first page therefore sits at 72, 72:

```json
{"id": "stamp-1", "type": "stamp", "page": 1, "x": 72, "y": 72, "label": "DRAFT"}
```

Stamps also accept optional `color` and `rotation`.

Initials use the `image` type, which serves signatures, initials and logos:

```json
{"id": "initials-1", "type": "image", "page": 3, "imageUrl": "/path/to/initials.png", "x": 504, "y": 720}
```

`imageUrl` may be a local file path or an HTTPS URL, but not a data: URI. Width and height are omitted here, so dimensions are auto-detected. The result is a visual image, not a certified or cryptographic digital signature.

Placement coordinates can come from `display_pdf`. That tool takes `url`, an optional `page` (default 1) and `elicit_form_inputs`. It returns a `viewUUID` and, for PDFs with fillable fields, `formFields` with each field's name, type, page and bounding box.

Eight other annotation types exist. `highlight`, `underline` and `strikethrough` use `rects`. `note` and `freetext` use `x`, `y` and `content`. `rectangle` and `circle` use `x`, `y`, `width` and `height`, and `line` uses `x1`, `y1`, `x2` and `y2`.